`default_headers`, `extra_headers`, `with_options(default_headers=...)` and `ANTHROPIC_CUSTOM_HEADERS` are four sources of custom HTTP headers in the `anthropic` Python SDK. From version 1.x, the SDK combines them without regard to letter case. If one source supplies `X-Team` and a later entry supplies `x-team`, the later entry takes the place of the first. Headers that the SDK sets on its own follow this rule too, so a later custom entry with the same name, in any casing, replaces them.